**Showing artifact viewers results from a member's connection**

A member of a Claude organization can show the viewers of an artifact results that come from the member's own connection; the Claude Data live sharing setting is what lets them do so. Changes to it are logged in the activity feed of Anthropic's Compliance API, `GET /v1/compliance/activities`. Where the record's `previous_value` is null, the organization had not set the setting and was running on its default. In the `ClaudeOrganizationSettingsUpdated` activity, this update is named `claude_data_live_sharing_enabled`.